Error handling for plugin version uploads in the Claude Enterprise Plugins API needs two branches for server failures. In one branch, storage is an open question: the version may have been saved, and resolving that depends on having noted `latest_version_id` ahead of the request. That branch covers every `5xx` except one. In the other branch, storage is confirmed and only registration was left incomplete, a state the API signals with `503 registration_pending`.